**Smallest realistic tool for Claude's Python tool runner, please. One argument is enough.**

Here is a calendar lookup written for `client.beta.messages.tool_runner()`, the beta SDK method that runs the tool loop:

```python
import json
from anthropic import beta_tool

@beta_tool
def list_calendar_events(date: str) -> str:
    """List all calendar events on a given date.

    Args:
        date: Date in YYYY-MM-DD format.
    """
    return json.dumps(
        {"events": [{"title": "Existing meeting", "start": "14:00", "end": "15:00"}]}
    )
```

The `@beta_tool` decorator makes the function a runnable tool. Its signature declares one string parameter, `date`, and a string return type. The docstring's first line says what the tool does, and the `Args:` entry gives the expected date format. The result is a dict serialized with `json.dumps(...)`, so the function hands back a string.